**How the Claude Cookbooks latency notebook tells cached from uncached attempts**

Comparing the baseline with prompt caching against the baseline without it is a job of the Prompt caching section in the Claude Cookbooks latency optimization notebook. The comparison rests on a field named `caching`, whose value is "off" in `baseline.jsonl` and "on" in `sweep.jsonl`. Each line also carries `round` and the six `Config` fields:

```
model, effort, thinking, speed, loop, commentary
```

These are some of the fields read by `Sweep` in `latency_stats.py`.